`user_profile_ids[]` is a filter on the Claude Admin API endpoint `GET /v1/organizations/external_storage`, which lists the buckets (External Storage) registered for Enterprise Frontier Safeguards (EFS). It accepts customer user profile IDs, which look like `uprof_011CZkZCu8hGbp5mYRQgUmz9`, and narrows the list to the matching buckets. The filter takes at most 10 IDs.